Futures data is among the things a user can ask Claude about after adding the Webull plugin from the Claude marketplace and connecting a Webull account. The plugin's tool list includes four names with the prefix `get_futures_`, ending in bars, depth, footprint and instruments. Spelled out, the Webull futures tools are `get_futures_bars`, `get_futures_depth`, `get_futures_footprint` and `get_futures_instruments`.